**Design note: one request builder for a Claude Sonnet 4.5 service and a Claude Haiku 4.5 service**

*Context.* A drafting service on Claude Sonnet 4.5 uses thinking budgets. A routing service on Claude Haiku 4.5 runs without thinking. Both call the Messages API through one shared builder, and both are moving to Claude Sonnet 5.6.

*Decision.* Change the builder once. The two migration lists differ in a single item.

*Shared removals and replacements.* The builder stops sending sampling parameters such as `temperature`. Assistant prefills, where the request supplies the start of the assistant's reply, are replaced, and so is the `output_format` parameter. The headers `context-1m-2025-08-07` and `interleaved-thinking-2025-05-14` are removed. `fine-grained-tool-streaming-2025-05-14` gives way to `eager_input_streaming: true` on each user-defined tool that needs it. Both teams check how they parse tool input.

*Thinking control.* Effort, set in `output_config.effort`, takes over. The drafting service trades its budgets for an effort level, starting at the default of `medium`. The routing service moves to adaptive thinking at `low` effort and raises `max_tokens`, its output limit:

```json
{
  "model": "claude-sonnet-5-6",
  "output_config": { "effort": "low" }
}
```

The `low` starting point follows from the routing code running without thinking, a rule that covers every starting model. The budget swap covers Claude Sonnet 4.6, Claude Sonnet 4.5, Claude Sonnet 4, and Claude Haiku 4.5.

*The one difference.* Only the Claude Haiku 4.5 service replaces any advisor that Claude Sonnet 5.6 rejects and expects encrypted advice.

*Out of scope.* Limiting batch requests to 128,000 output tokens is a step for neither service. It belongs to Claude Sonnet 5.5, Claude Sonnet 5, Claude Sonnet 4.6, and Claude Haiku 5.5.